**My tool received half a string and nothing threw. Why?**

*Streaming with `eager_input_streaming: true`, I wrapped everything in try/except expecting bad JSON to blow up. My file-writing tool just got shortened contents.*

That comes from how the Python and TypeScript Claude SDKs assemble streamed tool input. With eager input streaming, the API sends fragments unbuffered and unvalidated, and both SDKs accumulate them with a tolerant partial-JSON parser. Malformed input therefore often turns into a silently truncated object instead of an error. An unescaped quote inside a string value ends that string early, for example, and trailing garbage is dropped.

An exception handler is still worth keeping for JSON the SDK cannot parse at all, but you can't rely on it to detect bad input. Validate the parsed input against the tool's schema every time, before the tool runs.